**I passed `tool_result_max_bytes=0` to mean "no limit" on the Compliance API local session messages endpoint and got a 400. What's the right value?**

Use `-1`; `0` returns 400 Bad Request. No unlimited setting exists: `-1` requests the server maximum, about 1 MiB for each string, and larger values are clamped to it. The companion parameter `tool_use_input_max_bytes` behaves the same way, and both default to 10,000 bytes.

```bash
curl --fail-with-body -sS -G \
  "https://api.anthropic.com/v1/compliance/apps/sessions/local/clls_01HxKpLmNoPqRsTuVwXyZaBc/messages" \
  -H "x-api-key: $ANTHROPIC_COMPLIANCE_ACCESS_KEY" \
  -H "anthropic-version: 2026-10-21" \
  --data-urlencode "tool_result_max_bytes=-1" \
  --data-urlencode "tool_use_input_max_bytes=-1"
```

Blocks of type `text` on this Claude Enterprise endpoint are always capped at that same maximum of about 1 MiB. No parameter raises it, and a `text` block at the bound carries `"truncated": true`.